# Submit, poll, retrieve: getting batched answers from Claude

In batch processing with Claude, answers do not arrive in reply to the submission. Submitting a set of Messages requests first produces a new Message Batch. The system then handles every request on its own, asynchronously, while the developer's code checks the batch status by polling. When processing has ended for every request, the results can be retrieved. This create, process and poll sequence is the workflow of the Message Batches API.